**My understanding is that when the Small Business plugin asks what software I use, it avoids naming any brands itself. Have I got that right?**

That is correct. For the "tools already in use" question, the fourth of seven in the onboarding interview, the `smb-onboard` checklist in Anthropic's Small Business plugin instructs Claude to ask by category and never by product name. The scripted wording is: "Which tools do you already use day-to-day? Your bookkeeping software, email, online store or point of sale, a CRM, team chat…" Claude supplies only those kinds of tool, and the business owner is the one who names the vendors.